The redaction pass in the `root-cause-capa` skill of Anthropic's Claude for Manufacturing plugin turns the internal 8D (the eight-discipline corrective action report) into a customer version. The internal document holds cost data, other customers' names, supplier identity and internal process detail, and the customer version must not. The skill requires the pass to be a reviewable diff, never a silent filter, and that diff is what the quality owner approves. A recurrence stays in the customer pack, since the skill treats removing it as misrepresentation rather than redaction.